**Does effort level change the token ceiling for a compaction call?**

*We stream everything and run some agents at `xhigh`, a few at `max`. One `max_tokens` constant for all compaction requests, or several?*

Use several. For on-demand compaction on the Claude API (beta `compact-2026-09-04`), the baseline is a `max_tokens` of 16,000 or more on the compaction request. On a streamed request, raise it to 64,000 at `xhigh` effort and to the model's output limit at `max` effort. Setting it too low does not produce an error or a partial summary. If the summarization call is cut off, you get a 200 with empty `content`, no `compaction` block and `stop_reason: "max_tokens"`, and you then resend with more room or carry on without a summary.